**Switched to my other laptop and my Claude for PowerPoint chats aren't there. Where do they live, and would reinstalling the add-in wipe them on the first machine?**

Chat history in Claude for PowerPoint is stored locally in your browser using IndexedDB, and it is not synced across devices. That is why the second laptop shows none of it. Reinstalling the add-in does not remove the history, and neither does switching between Claude add-ins.

To get rid of it, clear it from Settings, which you can do at any time. Clearing removes only the copy in your browser. Messages and attached files that Anthropic keeps are not deleted by that step.